**Q: I stored my API token on our self-hosted Agent Proxy and added it to the secrets file. What goes in the Claude Tag custom connector form so the token itself stays off claude.ai?**

Enter the entry's id, which makes the credential a secret reference. With **Credential type** set to **Bearer** and the **Use secret references from your self-hosted agent proxy** checkbox selected, keep `Authorization` as the header name. Type the id, such as `example-api-token`, in the **Secret reference** column. The form saves it as `secret:example-api-token`.

Then put the target host, such as `api.example.com`, in **Allowed websites**. The host must be both in that field and in the entry's `allowed_hosts`.

If the checkbox is missing, don't type `secret:<id>` into the value field, because that text is saved as the secret itself.